"Perpetual" confidentiality is cut back to a reasonable period in some jurisdictions, and some states void an indemnity that covers the indemnitee's own negligence. Liability exclusions face limits too: certain US states restrict excluding gross negligence or willful misconduct, while EU and UK unfair contract terms rules, with UCTA 1977 and the Consumer Rights Act 2015 cited, constrain exclusions against consumers. These points, each marked `[jurisdiction — verify]`, are stated in the jurisdiction delta check of the saas-msa-review skill in Anthropic's claude-for-legal repository, which compares a SaaS contract's governing law with playbook positions.